`pip install anthropic` installs the Anthropic Python SDK, the library for calling the Claude API from Python. For a starter project, first make a directory and move into it, then create and activate a virtual environment named `.venv`, and run the install last:

```bash
mkdir claude-quickstart && cd claude-quickstart
python3 -m venv .venv && source .venv/bin/activate
pip install anthropic
```